`Anthropic\Beta\Sessions\BetaManagedAgentsFileResourceParams` is the PHP class for a file mount in a Claude Managed Agents session. Its `with()` method receives `fileID`, identifying a file already uploaded, and `mountPath`, the location where that file is mounted. The object belongs in the `resources` array at session creation. This form needs PHP SDK 1.0.0 or later; earlier versions require a `type:` argument on most `::with()` calls.

```php
use Anthropic\Beta\Sessions\BetaManagedAgentsFileResourceParams;

$mount = BetaManagedAgentsFileResourceParams::with(
    fileID: $file->id,
    mountPath: '/data.csv',
);
```